`prefix_diff.py` has limited knowledge of model pairs when it compares Claude API requests that use per-model `system` or `tools`. It passes one case: a round trip through a model that doesn't run the preserved-thinking prefix check, recognized by its Claude API ID, where the return undoes the change. Beyond that, the script doesn't know which models read each other's thinking blocks. It flags the first switch, and also a return that replays new blocks from the other model, even where the API accepts them. The probe confirms whether those flags are real.